# Who does what when a custom Skill enters claude.ai or Claude Cowork

In a Claude Enterprise organization, several people handle a custom Agent Skill (a directory of instructions and optional scripts for Claude) on its way to use. The table sorts the work by person.

| Person | Responsibility |
| --- | --- |
| Admin | Turns on **Plugin security scanning** in claude.ai, on the **Policy settings** page under **Organization settings**: https://claude.ai/admin-settings/plugins/policy |
| Skill author | Keeps API keys, tokens, and passwords out of Skill content, supplying them through environment variables or a secure credential store |
| Reviewer | Completes the manual review checklist before deployment, including a check of Skill files for hardcoded credentials |
| Member | Uploads or edits the Skill in claude.ai or Claude Cowork, which triggers a scan once the setting is on |
| Organization owner | Can allow some Skills that failed the scan |
| Member whose custom role can manage **Libraries** | Can also allow some Skills that failed the scan |

The member's experience depends on the scan status. While the scan is incomplete, the Skill is blocked. A failed scan blocks it too. A pass with a warning leaves it usable, shown behind a caution notice.

Note the word "some" in the last two rows: the ability to allow a failed Skill doesn't extend to every failure.

Developers who upload through the Claude API are absent from the table because the setting doesn't reach them. Skills sent to `/v1/skills`, from code or from the Claude Console, go unscanned. Scanning also skips Skills that predate the setting, and organizations with certain data handling configurations, such as customer-managed encryption keys (CMEK), zero data retention (ZDR), or HIPAA readiness.